**Why a timed link request doesn't skip Claude's modal**

A browser needs a user gesture before it opens a new tab. If an MCP App fires `ui/open-link` from a timer, from code with no preceding gesture, or too late, once the browser's activation window has run out, that gesture is missing. Claude then doesn't bypass the **Open external link** modal, because clicking to confirm there provides the gesture. A request right after a real action like a button click satisfies this rule, called the user-activation requirement.